**`invalid_client` in the Claude Desktop log when connecting to BigQuery. Meaning?**

It has two possible causes when Claude Desktop on third-party inference signs in to one of Google's remote MCP servers. Either the **Client secret** in the server's entry belongs to some other OAuth client than the one named in **Client ID**, or that secret has been deleted in Google Cloud. This differs from `client_secret is missing`, which means the entry has no secret at all. Both messages are written to `main.log` in the logs directory on the user's device. For `invalid_client`, add a new secret to the client under **APIs & Services → Credentials**, update the entry, and have users sign in again.